**A friend wants to chat with Claude through my Claude Code channel. Any downside to adding him to the allowlist? It's only messaging, right?**

It can be more than messaging. Some channels (MCP servers that push events into a running Claude Code session, currently in research preview) declare a capability called permission relay, which forwards the session's permission prompts so they can be answered remotely. When a channel declares it, the sender allowlist also determines who can answer those prompts. Anyone able to reply through that channel can approve or deny tool use in your session. Add your friend only if you'd trust him to make those decisions for you.